The value `model_context_window_exceeded` appears in `stop_reason` when Claude's generation stops at the context window limit. A request can get this far because the Claude API accepts it even if input plus `max_tokens` is larger than the window. To see how large a conversation is before sending it, use token counting.